**Short Claude API calls work fine, but my biggest generations sometimes die with no reply at all, not even an error body. What could be going on?**

An idle connection may be getting dropped along the way. Some networks close connections that stay quiet, after a period that varies, and the request can then fail or time out without you ever receiving a response from Anthropic.

For long-running requests, particularly ones that exceed 10 minutes, consider one of two alternatives. The streaming Messages API delivers the response incrementally as events. The Message Batches API lets you poll for results.

Also check `max_tokens` on the failing calls. Avoid setting it to a large value unless you are using streaming or the Message Batches API.